Claude does not run a developer's own functions. If an application offers a `search_database` tool through the Claude API and Claude wants to look up a record, the lookup happens in the application's code, using the input that Claude supplied. The output then has to travel back to Claude before the conversation continues. Two names mark the ends of this exchange: Claude's request arrives in the response as a `tool_use` block, and the application's answer goes back in a `tool_result` message.